# Worked example: Kubernetes settings for a 0.16.0 to 0.20.0 upgrade of self-hosted Claude Managed Agents

An operator runs self-hosted Claude Managed Agents 0.16.0 on Kubernetes with the egress gateway. Images are preloaded on the nodes, Argo CD manages the deployment, and one agent is paused. Here are four of the settings the operator reviews.

| Setting | Current state | Change |
| --- | --- | --- |
| `dispatcher.retentionDays` | `7` | `0` |
| `egress.gateway.internalCIDRs` | Includes IPv6 entries | IPv6 entries deleted |
| `egress.gateway.resources.limits.memory` | Below `1Gi` in the sandbox values file | `1Gi` |
| `image.pullPolicy` | Another value | `IfNotPresent` |

**Retention comes first.** Releases 0.17.0 and earlier can delete files a session still needs whenever retention is above `0`. The operator pushes `0` through Argo CD to the running old release before upgrading. Because of the paused agent, the value stays at `0` until that agent's sessions have run again.

**The address list is trimmed.** The new chart refuses IPv6 entries in `egress.gateway.internalCIDRs`, which affects upgrades from 0.17.0 or earlier. The operator also confirms that the egress gateway reaches the Kubernetes API, DNS, and the server without relying on that list.

**Gateway memory goes up.** Under `1Gi`, the egress gateway can exhaust its memory and cut sandboxes off. From 0.17.0 or earlier, set the value explicitly if the sandbox values file holds a lower limit, as here, or if you pass `--reuse-values`.

**The pull policy changes everywhere.** Coming from 0.16.0 or earlier with preloaded images, sandboxes don't start without `IfNotPresent`, so the operator edits every sandbox values file.